"Request usage credits" is a link that members of seat-based Claude Enterprise plans see when they hit their included usage limit. Clicking it sends organization Admins a request either to move the member to a Premium seat, if they currently hold a Standard seat, or to enable usage credits for their account so they can work past the limit. The link then changes to "Request sent to admin".